# Lesson: caching or deferring a browser toolset

The browser use tool on the Claude Messages API is a client toolset: one entry, `browser_toolset_20260801`, that declares a fixed set of member tools for your application to run. Two optional settings affect how that definition is loaded, and they don't mix on the same entry. The rules are identical for `computer_toolset_20260801`.

## Option one: load it up front and cache it

`cache_control` sets a prompt-cache breakpoint. Here it accompanies a `configs` object that enables the `javascript_exec` member:

```json
{
  "type": "browser_toolset_20260801",
  "configs": {
    "javascript_exec": { "enabled": true }
  },
  "cache_control": { "type": "ephemeral" }
}
```

## Option two: defer it behind tool search

`defer_loading` keeps a tool out of the initial system prompt until tool search finds it. For a toolset, the flag belongs on individual members inside `configs`. Tool search loads and expands the toolset as one definition, so all enabled members must agree on the value. Placing the flag on the entry, or mixing values among enabled members, results in an `invalid_request_error`.

Once all enabled members defer, the toolset can be surfaced only by a tool search tool that is not deferred itself. Declare one, such as `tool_search_tool_regex_20251119`, in that same request.

## Why the two don't combine

Deferred definitions fall outside the cached prefix. When you switch the entry above to deferred members, remove its `cache_control` line and put the breakpoint on a tool that isn't deferred.